**When one unknown key stops a Claude Code plugin from loading**

A single stray key can keep a whole Claude Code plugin from loading, depending on where it sits in the manifest. At the top level of `plugin.json`, Claude Code just drops it. Placed within a `monitors` entry, an `lspServers` config, a `channels` entry or a `userConfig` option, the same unknown key is treated as an error. Those four kinds of object accept only keys that Claude Code recognizes, which is why they are called strict objects.